# Architecture review: shared refusal fallback for Go and Java services

**Proposal.** A Go gateway and a Java batch job will both use the Claude SDK's beta refusal fallback middleware, with one shared list of entries (each a model plus request overrides), for non-streaming calls.

**Wiring.** The reviewers confirmed how each language passes the middleware's state object.

```go
state := &betafallback.BetaFallbackState{}
// pass: betafallback.WithBetaFallbackState(state)
```

```java
var state = BetaFallbackState.create();
// pass: RequestOptions.builder().fallbackState(state)
```

Both teams will register the middleware on the client, which lets it get the request ahead of any rewriting by a cloud platform's client. The gateway's metrics middleware must be registered after it, since retries skip anything registered earlier.

**Risk 1: a setting that the fallback model rejects.** The batch job sets `speed` and an effort level. The middleware forwards them without adjustment, and a fallback model that doesn't support them answers with its 400 error. The mitigation is to set both on each entry.

**Risk 2: an error ends the chain.** In Go and Java, as in Python, TypeScript and PHP, an error from a non-streaming retry is raised; Go first resends a token-carrying retry once without the token after a 400. Later entries don't rescue the call. Only C# and Ruby advance to the next entry, with C# raising the last entry's error and Ruby returning the refusal if the last entry fails. Both services therefore need error handling around the call.

**Not a risk: a failing credit token.** The token that a refusal can carry is sent on the retry with `mode: "best_effort"`, so its failure doesn't make the retry fail.